**Producing a reviewable report from a few graded cases**

A developer has graded several trial cases for a Claude-powered app and needs something the owner can open. In the build-eval workflow, that takes two moves. First, the cases are saved under `.claude/hillclimb/<flow>/baseline/` in the format the full runner will later use: rows in `results.jsonl`, plus a `traces/<id>_rep0.json` file for every case. Second, the flow directory is passed through the report builder, whose output is `report.html`.